A graduate student clones a new repository and wants to start a session there that he can drive from elsewhere. On an older release of Claude Code, the command simply quit when he ran it in a folder he had never opened before.

Claude Code 2.1.284 changed that behavior for this command:

```
claude remote-control
```

In a folder that the user hasn't trusted yet, it now asks for workspace trust on the terminal instead of exiting. Workspace trust is the user's confirmation that Claude Code may treat the folder as trusted.

He runs `claude remote-control` in the freshly cloned directory and answers the trust question there. Because the question appears on the terminal, he needs to be looking at that terminal to respond before he walks away.